With only a setup token exposed on a Claude Enterprise MCP tunnel, the work has two stages: revoke it, then check the certificates and tokens. With only a connect token exposed, a third stage follows those two, which is deploying new connect tokens. Both paths come from the same procedure, "Respond to a leaked token", which covers a single kind of exposed token.